An accounting software team passes its approved invoice-formatting folder around by chat message. Several developers hold copies, and nobody can say which is current or who maintains it. They want one deployment that the whole group can use.

The folder is an Agent Skill, a directory with `SKILL.md` and bundled files. On Claude Platform, the deploy step is to upload it through the Skills API (`/v1/skills`) for workspace-wide access. Skills uploaded this way are available to all workspace members, although sharing works differently on Claude Models on Google Cloud (Anthropic managed).

Deployment also includes documenting the Skill in an internal registry that the organization maintains, recording its purpose, owner, and version. For this team, the entry would say that the Skill formats invoices, name the billing team as owner, and list the version currently deployed.